# Release briefing: Claude Desktop v19.28495.1 for administrators

Claude Desktop v19.28495.1 shipped on 2026-12-15, and its notes also covered 19.28495.0, which some computers got first. Five changes to existing managed settings fall into two groups: options that became available, and existing values or actions that started doing more.

## New choices

| Setting | What was added |
| - | - |
| `inferenceGatewayOidc`, `inferenceIdpOidc` | The option `browserFallback` |
| `inferenceCredentialKind` | Support for `interactive` with the provider `anthropicGoogleCloud` |
| `usageTags` (beta) | The options `chatsAndSessions` and `header` |

The purpose of `browserFallback` is to let a sign-in carry on in the browser if the account broker of the operating system fails or is missing. The credential kind `interactive` stands for Sign in with Google, and `anthropicGoogleCloud` is the provider value for Claude Models on Google Cloud, Anthropic managed. For `usageTags`, the option `chatsAndSessions` accepts `off`, `optional`, or `required`, and it counts as `off` if unset.

## Wider effects

Two changes altered the reach of configurations that administrators might already have had in place.

Removing a host from `sshHostAllowlist` gained a further consequence. After the update, removal also closed open connections to that host and ended the work running on it. An administrator who edits the list while people are working on the host stops that work.

The value `all` of `remoteFileDownloads` grew to cover script files, for example `.js`, `.ps1`, and `.bat`. A configuration that already used `all` picked up those file types with the update.